Changing effort partway through a conversation narrows the choice of backup models on the Claude API. Per-message effort travels as a `system` message, so it follows the rule for mid-conversation changes: every model named in `fallbacks` must support `system` messages. That excludes Claude Sonnet 5, which doesn't. With Claude Opus 4.8 the effect is quieter, since that model disregards per-message effort and reports nothing. Both points apply to the server-side fallback beta.